A research coordinator at a small device company stops work midway through drafting a trial protocol and later wants to know which stages have already finished. She is using the clinical-trial-protocol skill in the healthcare plugin of Anthropic's GitHub repository anthropics/healthcare, which saves its progress in "waypoint" files so an interrupted workflow can continue from any step.

The file to open is `waypoints/intervention_metadata.json`. Once Step 4 (Clinical Protocol Operations and Statistics) has written its sections, the skill tells Claude to make two changes there: add `"04-protocol-operations"` to the `completed_steps` array, and set `protocol_status` to `"sections_complete"`.

If she finds that entry in the array and that status value, the operational and statistical sections have been generated. The status means the sections exist, while the final concatenation of the protocol is still pending in Step 5.